**Lab exercise: predict, run, compare (Messages API, Python SDK)**

Read the program, write down your answers, then check them below.

```python
message = anthropic.Anthropic().messages.create(
    model="claude-opus-5-6",
    max_tokens=1024,
    messages=[
        {"role": "user", "content": "Hello, Claude"},
        {"role": "assistant", "content": "Hello!"},
        {"role": "user", "content": "Can you describe LLMs to me?"},
    ],
)
print(message)
```

1. The `"Hello!"` turn was typed by the programmer. Is that allowed?
2. All three entries use strings for `content`. Will the reply do the same?
3. Which fields surround `content` in the printed result?
4. What would you remove to make this a single-turn request?

**Answers**

1. Yes. An earlier `assistant` turn need not be real Claude output, and you may author it yourself. The final position in `messages` is different: an `assistant` message placed last is a prefill, text that Claude continues, and prefilling has its own rules. Whether it is accepted depends on the model.
2. No. A string is one of two forms that a request accepts, the other being an array of blocks. The response uses an array, for instance `[{"type": "text", "text": "Sure, I'd be happy to provide..."}]`.
3. You should see `id` (a value like `msg_018gCsTGsXkYJVqYPxTgDHBU`), `type` equal to `"message"`, `role` equal to `"assistant"`, `model`, `stop_reason` (such as `"end_turn"`), `stop_sequence`, and `usage`, which counts `input_tokens` and `output_tokens`.
4. Drop the last two entries. The call itself stays identical, with `messages=[{"role": "user", "content": "Hello, Claude"}]`.